**Progress log versus feature checklist: aren't those the same file?**

*I'm new to Claude's memory tool and setting up a multi-session coding project. Having both looks redundant to me.*

They answer different questions. In the multisession development pattern for the memory tool, which keeps Claude's files under `/memories` between sessions, the feature checklist defines the scope of the work. The progress log tracks what has been done and what comes next. A third item belongs alongside them: a reference to any startup or initialization script that the project needs.

Each new session reads these memory files first. That restores the project's state, so the agent does not have to explore the code base again or retrace decisions that an earlier session already made.